**Is SEP-2148 still the current rulebook for MCP contributor roles, and who wrote it?**

SEP-2148, titled "MCP Contributor Ladder", is a Process-type proposal of the Model Context Protocol (MCP) project. David Soria Parra (@dsp-ant) and Sarah Novotny (@sarahnovotny) authored it, David Soria Parra sponsored it, and it was created on 2026-01-15 and submitted as PR #2148 in the modelcontextprotocol/modelcontextprotocol repository on GitHub.

Its status is Final, which calls for some care when you read it. A Final SEP is kept as a historical record of the design as it was accepted, so changes made to the protocol after finalization do not show up in it. For authoritative requirements, use the current MCP specification and its changelog.